**`content_block_start` reopens the incomplete block**

`content_block_start` is sent again for an interrupted block when a request resumes a turn in Resumable Messages (Claude API, beta). The stream doesn't continue from the middle of the block. It resends the block from its start, with previously returned output first and new output after it:

```sse
event: content_block_start
data: {"type": "content_block_start", "index": 0, "content_block": {"type": "text", "text": ""}}

event: content_block_delta
data: {"type": "content_block_delta", "index": 0, "replayed": true, "delta": {"type": "text_delta", "text": "An ind"}}

event: content_block_delta
data: {"type": "content_block_delta", "index": 0, "replayed": false, "delta": {"type": "text_delta", "text": "ex speeds up"}}
```